When a team wants a new Fibery Space that is ready to run for some process, or wants to alter a Space it is already using, the work involves things like creating databases and their fields, linking to databases that already exist, and setting up workflows. The Fibery plugin in the Claude marketplace includes a component that, by its listing's account, carries out this design and building directly inside the connected workspace. That component is `fibery-architect`.